**Which repository grants won't show up when I read a Bundle through the API?**

*Building an access report on the Claude Tag API and want to footnote the blind spots.*

Get Bundle Repositories omits four kinds of access. Two of them can be write access:

* Access to a personal account's repositories
* Access through a GitHub Enterprise host that uses a port other than 443 or is set up twice

The other two can return later:

* Access to a GitHub organization that was disconnected, which can work and be listed again if the connection comes back
* Access to a repository that the GitHub App stopped reaching, which can work and be listed again if the repository comes back

The API is in beta, for Claude Enterprise organizations only.